The beat/miss analysis in the equity-research earnings command of Anthropic's anthropics/financial-services repository measures reported results against what was expected. Revenue and EPS (earnings per share) are each compared with consensus, with the gap expressed as "Beat/Miss by $X or X%". Key segment performance is set against expectations as well. The command also directs Claude to go past the numbers and "Explain WHY results differed".